A developer planning a launch date for an app that accepts Claude accounts has no fixed review time to plan around, and the app isn't open to everyone until Anthropic has reviewed it. Invoiced billing removes the need for review and domain verification, and so does restricting the app to the developer's own organization. These rules govern publishing in the Sign in with Claude beta.